A bookkeeping startup is packaging a Docker image that handles a single reconciliation session and then exits. Its developer is unsure which API key belongs inside the image. With Claude Managed Agents (beta) and a self-hosted environment, where tools run in the startup's own container, the Python entrypoint needs no credential on the client. The worker authenticates with the per-session work secret.

```python
import asyncio
from anthropic import AsyncAnthropic
from anthropic.lib.environments import EnvironmentWorker


async def main() -> None:
    async with AsyncAnthropic() as client:  # no credential
        task = asyncio.create_task(EnvironmentWorker(client, workdir="/workspace").handle_item())
        await task


asyncio.run(main())
```

`handle_item()` services one work item that the host's poller already claimed. It takes no arguments here because it reads the forwarded `ANTHROPIC_*` variables, including `ANTHROPIC_WORK_SECRET`. `ant beta:worker poll --on-work` does not set that secret for the spawn script, which must read it from the work-item JSON on stdin and forward it. A production entrypoint also wires SIGINT and SIGTERM to `task.cancel`.